**Claude Console sequence for an Azure Key Vault CMEK key**

The Claude Console handles a customer-managed encryption key (CMEK) from Azure Key Vault on Claude Platform in five ordered steps:

1. Open **Encryption keys** on the Data retention page.
2. Click **Add key**, type a **Display name**, choose **Azure Key Vault** and click **Continue**.
3. Enter the key details and click **Add**.
4. Click **Verify** beside the key.
5. Attach the key to a workspace, which can't be undone.

The Admin API can script this add-and-attach work as an alternative.